Kwame has inherited an unfamiliar project and keeps copying source files into a chat, one at a time, to ask how they connect. He would rather have an agent that browses the folders itself. The Agent SDK workshop (anthropics/agent-sdk-workshop) offers this in its Python breakouts through the `code` tool category, a pre-built group of tools that is useful for codebase exploration.

Three tools come with it: `list_files`, `read_file` and `search_code`. Kwame adds the category to his breakout's `config.py`:

```python
TOOL_CATEGORIES = ["code"]
```

One trait sets `code` apart from categories such as `schedule` or `support`. Those read from specific JSON files like `calendar.json` or `tickets.json`, whereas `code` reads from any directory. Following the workshop's naming pattern, the search tool's full name is `mcp__code__search_code`.